**Auth failure in Claude for Foundation Models: which error? Is it a `LanguageModelError` case?**

It arrives as a `ClaudeError`. In the Claude for Foundation Models Swift package (beta), an authentication failure surfaces as `ClaudeError.missingCredential`. When you use App Attest, the Apple service that proves an installation is a genuine build of your registered app, it surfaces as `ClaudeError.attestationFailed`.

```swift
do {
  let response = try await session.respond(to: prompt)
  print(response.content)
} catch ClaudeError.missingCredential {
  // Prompt for a Developer API key.
} catch ClaudeError.attestationFailed {
  // App Attest authentication failed.
} catch {
  // All other errors.
}
```

A permission error is separate and reaches only the general `catch`.